**Q: I assumed the compliance log entry for a new federation rule contains the rule's entire matching logic. I was going to rebuild our rules from it. Does it?**

It doesn't contain all of it. The Claude API's `GET /v1/compliance/activities` reports a new OIDC federation rule as `platform_federation_rule_created`. Such a rule allows tokens from a federation issuer (a registered external identity provider) to authenticate as a service account, a user or an OAuth app.

A rule may additionally match on token claims or on a condition expression, and neither is included in this event. A rule can therefore have matching criteria that its creation activity doesn't show. Use the event to learn that a rule was created, but don't treat it as the full definition.